An operations lead at a publishing house asks a simple question before a reorganization: who is actually in this team right now? Her engineer already has the team's identifier and needs the request that answers her.

The Claude Compliance API provides List Compliance Group Members for this. It is a GET request whose path names the group and then ends in `members`:

```
GET /v1/compliance/groups/{group_id}/members
```

The engineer substitutes the group's identifier for `{group_id}`, and the endpoint lists the members of that group. The `group_id` sits in the middle of the path, between `groups` and `members`, so each request concerns one group. To answer the same question about a second team, he sends another GET request with that team's `group_id` in the same position.